**A browser window nobody asked for**

Felipe's token script always opens the company's sign-in page. Users of Claude Desktop on 3P complain that it pops up when they did nothing, and even when a scheduled job starts while they are away.

The script, a credential helper that prints the app's inference token, can find out why it was started. Claude Desktop sets `CLAUDE_HELPER_CONTEXT` on every invocation so the helper can decide whether interactive authentication, such as opening a browser or prompting for a device code, is appropriate.

| Value | Meaning |
| - | - |
| `interactive` | The user started a session and is present; interactive sign-in is acceptable. |
| `mid-session-refresh` | A running session's credential expired; prefer a silent refresh. |
| `scheduled-task` | A scheduled task started with no user present. |
| `setup-test` | The in-app configuration window's connection test. |
| `background` | A background probe or health check. |

Felipe opens the browser only for `interactive`.